Law&Company's SuperLawyer, a Claude-powered AI legal assistant for lawyers in South Korea, achieved a free-to-paid conversion rate of 60.2%, according to Anthropic's case study. The same case study reports second-month retention of 79.1%. The first number describes free users becoming paying ones, and the second describes users staying on into their second month.